Claude artifacts, the documents, decks, designs and similar work that Claude builds in a panel beside the chat, can be requested in two ways. A user can name the kind they want, or describe the work and let Claude pick the kind that fits the task. If the work matches none of the standard kinds, as with a quiz or a planner, Claude builds a custom artifact for it.